**Resuming deliveries once the receiver is fixed**

You've removed the redirect that got your endpoint disabled, and now you want Anthropic to deliver events about your organization again. There's no need to create a new endpoint. An update to the existing one, `POST /v1/organizations/webhooks/{webhook_endpoint_id}` in the Admin API, re-enables it when the body is:

```json
{"state": "enabled"}
```

Anything skipped in the meantime stays undelivered and needs a catch-up. Organization webhooks are a beta feature of the Claude API.